**Troubleshooting: changes on a Claude Tag channel's Configure page**

Claude Tag is Claude in Slack. A channel's Configure page sets how Claude behaves in that channel. These entries cover cases where a change can't be made or doesn't seem to take effect.

*I can open the link but can't edit anything.* Check two things. The Configure page is hosted on claude.ai, so you have to be signed in to your Claude organization before you can edit it. If you are signed in and the page is still read-only, an admin may have restricted editing for members.

*I saved new Channel instructions and can't tell whether Claude has them.* The **Channel instructions** field holds the channel's standing guidance. A saved change applies to new sessions started in that channel, so confirm that you saved the field and check the result in a new session there.

*I want to add a service under Connections and there is no control for it.* This is expected. On the **Tools and access** tab, **Connections** lists the services that Claude can reach from the channel, and any allowed domains appear with it. Both lists are for viewing only on the Configure page. A channel's connections are set by an admin. The list is still useful when Claude says that it can't reach something, since the likely cause is that the channel wasn't granted that access.

*I can't add a plugin.* The **Plugins** card, also on **Tools and access**, shows the plugins that the channel has, and you can normally add more from it. The exception is a channel where an admin has restricted editing to admins.